**Q: One of our internal plugins broke in Claude Desktop: a large file it needs isn't the real file anymore. It's stored in Git LFS. What do we do?**

What you're seeing is a placeholder. For third-party (3P) deployments, Claude Desktop v20.24353.0 (2027-01-05) changed plugins from an organization's Git marketplaces so that files kept in Git LFS arrive only as placeholders, on every computer.

The fix is in the repository. Commit the file that the plugin needs without Git LFS. Then, if you have pinned a commit, update the pin so that it points to a commit that contains the real file.